# How to Set Up the Legal Builder Hub Plugin

The Legal Builder Hub plugin in Anthropic's claude-for-legal repository finds and installs community legal skills. These steps cover a first setup.

**1. Run the cold-start interview.**

```
/legal-builder-hub:cold-start-interview
```

The interview asks about your practice type, industry, team size and comfort with tooling. It is also the starter pack recommender: from your answers it proposes a matching set of community skills and installs the ones that you pick.

**2. Know where the configuration lives.** The plugin keeps its configuration in this file, which survives plugin updates:

```
~/.claude/plugins/config/claude-for-legal/legal-builder-hub/CLAUDE.md
```

**3. Add registries that you trust.** The default registry list in that file contains only `lpm-skills`. To add others, use `/legal-builder-hub:registry-browser` or edit the file yourself.

**4. Search, then install.**

```
/legal-builder-hub:registry-browser [query]
/legal-builder-hub:skill-installer [skill]
```

The first command searches your watched registries for skills. The second installs one community skill in a sequence of steps: it gates the skill against the allowlist, fetches it, shows you the raw `SKILL.md`, performs a trust check, runs QA, and then installs.

**5. Decide how you want registry news delivered.** The plugin's registry-sync agent watches your registries for new and updated skills. Its Slack notifications depend on a Slack MCP server being configured in your environment. If you have none, the agent writes its digest to a file.